**Runbook: what has to happen before Claude in Microsoft Foundry can attribute requests**

A user profile represents one of your end customers, and its ID tells Anthropic which customer a Claude request belongs to. Work through these gates in order before any Claude in Microsoft Foundry request carries an ID.

**Gate 1: Confirm where the deployment is hosted.** The gates below apply to deployments hosted on Anthropic. If yours is hosted on Azure, stop here and contact your Anthropic account team before you send any user profile IDs.

**Gate 2: Create the user profiles somewhere else.** Microsoft Foundry has no `/v1/user_profiles` endpoints. Create the profiles in an organization on the Claude API. Its credentials manage the profiles, while requests to Claude keep using your Foundry credentials.

**Gate 3: Ask for the link.** The organization that holds your Foundry resource must be linked to the organization that creates the profiles. Send your Anthropic account team two values:

- the Azure tenant ID of the Foundry resource
- the ID of the organization that creates your user profiles

**Gate 4: Wait for confirmation.** Until the link exists, a request carrying the ID of a profile from your Claude API organization returns a `400`. Keep IDs out of Foundry traffic until the account team confirms the link.

**Gate 5: Send the ID as a header.**

```
anthropic-user-profile-id: uprof_011CZkZCu8hGbp5mYRQgUmz9
```

Claude Platform on AWS and both versions of Claude Models on Google Cloud, Anthropic managed and Google managed, take the ID in this same header. On Foundry the header works only once the organization link is in place.